Seven categories of material can appear in the citations of a Westlaw Deep Research report run through Claude: case law, statutes, regulations, administrative materials, secondary sources, Practical Law, and current awareness content, which includes JD Supra. Reports drawing on this range are what CoCounsel Legal subscribers receive from the CoCounsel Legal plugin in Anthropic's claude-for-legal repository.